# Worked example: creating a parent-level Compliance API key

Dana is a parent organization admin at a company enrolled in centralized management, the beta for Claude Enterprise plans that gives a parent organization its own console at admin.claude.com. She wants one API key that reaches the Compliance API for all of the child organizations, the individual Claude organizations under the parent.

The company has a Claude Enterprise organization under its parent, which matters because creating keys in this console requires at least one. On the API keys page Dana selects "Create key" and names the key, but no compliance scopes are offered. The cause is the Compliance API switch above the key list, which is off. Turning it on enables the Compliance API for every organization under the parent and also starts compliance event logging for all of them.

With the switch on, she selects `read:compliance_activities`, one of the compliance scopes that grant access to the Compliance API. She skips `read:rbac_groups` and `write:rbac_groups`, which let a key read or manage groups and their members. She also skips `delete:compliance_user_data`; a key with that scope can permanently delete data in any organization under the parent, so the console would ask her to confirm it first.

Dana selects "Create", then "Copy key", and stores the value somewhere safe, because it can't be viewed again. The key works across every organization under the parent.

Back on the API keys page, the key is listed with its scopes, organization, creator, and creation date. It belongs to the parent organization, not to Dana, so it stays active even if she is later removed from the parent.